Capitalization is the detail to watch when porting an Enterprise Frontier Safeguards (EFS) bucket lookup between languages. The lookup lists External Storage, the Admin API's registered buckets, filtered by as many as 10 customer user profile IDs. Go ends the filter name in capitals with `UserProfileIDs`, C# doesn't with `UserProfileIds`, and PHP starts lowercase with `userProfileIDs`. Ruby, TypeScript and Python share `user_profile_ids`. Two languages use method calls: `.user_profile_ids()` in Rust and `.addUserProfileId()` in Java. On the command line, the CLI option is `--user-profile-id`.